**I'm brand new to skills in Claude. Should I jump straight into writing my own?**

Anthropic recommends starting simple: use its pre-built skills first, so you understand how skills work before you create a custom one. A skill gives Claude specialized knowledge and workflows, and the built-in set covers Excel spreadsheets, Word documents, PowerPoint presentations, and PDFs.

With Code execution and file creation turned on, Claude uses these automatically when they're relevant. Ask "Create a PowerPoint presentation about Q3 results," for example, and Claude applies the PowerPoint skill without being told to. After you've watched a few of these run, move on to building a custom skill for your own workflow.